A data engineer is used to scripts that do the same thing on every run. She builds an assistant on the Agent SDK to tidy up incoming reports, and she notices that two runs over different files take different steps. She wonders whether that is a bug.

It is how the tool works. Claude Code and the Agent SDK can execute code, access files, and interact with external services on her behalf, and they choose those actions dynamically from context and goals instead of following predetermined code paths. That flexibility is why the assistant is useful. It also means that the files, webpages, and user input the agent processes can influence what it does, an effect sometimes called prompt injection. She should treat each incoming report as content that can steer her agent.